**Q: What output cap should I put on batch requests for Claude Sonnet 5.6? Our overnight report generator on Claude Sonnet 4.6 asks for very long outputs.**

A: Keep each batch request at or below 128,000 output tokens. Go through your batch code and lower any output limit that is set above that number before you switch the model ID to `claude-sonnet-5-6`. The step applies when you migrate from Claude Sonnet 5.5, Sonnet 5, Sonnet 4.6, or Claude Haiku 5.5.

Coming from Claude Sonnet 4.6, one more change affects how much fits under the cap: the same text produces about 30 percent more tokens on Claude Sonnet 5.6. Compare token usage on a few whole requests before you rerun the full job.